**Q: How is it decided which Slack workspaces "belong" to us in the Claude Tag API? And can I tell "not ours" from "typo in the ID"?**

Ownership comes from a connection. An organization owner connects the Slack workspace to your organization in claude.ai, and for as long as that connection is active, your organization owns the workspace along with its channels.

On the second part, the error won't separate those cases. The Claude Tag API, a beta for Claude Enterprise organizations only, answers a request for a channel or workspace that you don't own with the same `404` that it gives for one that doesn't exist. When you hit one, check both possibilities: the ID might be wrong, or the workspace might have no active connection to your organization.